# The role of `user.interrupt` in recovering from async tools errors

In Claude Managed Agents (beta, header `managed-agents-2026-04-01`), the `user.interrupt` event appears in several error situations of a session with async tools, as a remedy, as a cause and as a side effect.

As a remedy, an interrupt ends the agent's open scripts. A `session.error` event on the stream doesn't always do that: many errors stop the agent while its scripts remain open, and the session then stays `running`. That status is expected, and a developer who wants the scripts ended interrupts the agent.

The interrupt also remains available when other events are blocked. If the workspace doesn't allow the session's inference geography, a `user.message` event gets a 400 and an answer to a call might get that error too, yet the agent can still be interrupted. The fix is to allow the geography again. When the stream showed `model_request_failed_error` for this reason, with a message that doesn't name the geography, the developer then sends a message.

As a cause, an interrupt produces a 400 when it shares a request with a `user.message` event while the session is at `requires_action`. Sending the interrupt in its own request avoids the rejection.

As a side effect, an interrupt is one occasion on which the server closes a call. The call then has an error result that the developer never sent. If the call's work must not continue, the developer's own code has to stop it. An error result alone doesn't prove that the server closed the call, since denied calls and failed built-in or MCP calls get error results too.